An operations lead at a solar-panel monitoring company takes weekly screenshots of Access Transparency records, hoping to show months later that nothing was rewritten. The strongest evidence she can hold is her own archive of checkpoints from the transparency log (beta). A checkpoint is a short signed statement that commits to every log entry so far.

Anthropic's open-source verifier, `axt-verify`, supports this with two flags:

- `--save FILE` writes the checkpoint that a run verified, verbatim.
- `--from FILE` on a later run makes the log prove that it still extends that checkpoint.

She should archive a saved checkpoint in storage her company controls, for example daily. Months later, a consistency proof, which shows that the log only grew, must still lead from the archived checkpoint's tree size to whatever checkpoint the log then serves. If it does not, verification fails.